An instant redraw, with no animation, is what Anthropic's build-dashboard skill asks of a Chart.js chart once a filter change has supplied new labels and data. Chart.js provides this through the `'none'` update mode, which turns animation off. For that reason the skill's `updateChart(chart, newLabels, newData)` helper, found in the data plugin of anthropics/knowledge-work-plugins, finishes by calling:

```javascript
chart.update('none');
```